While preparing a class exercise, a university teaching assistant clicks a link in an example notebook and lands on a page that no longer exists. He wonders whether something so small is worth reporting, and under what category. In the Claude Cookbooks repository (anthropics/claude-cookbooks on GitHub), it counts as a bug report.

The repository's Issue & Contribution Guidelines name four kinds of problem that bug reports are for:

- broken links or missing files
- code that doesn't execute properly
- incorrect or outdated information
- missing dependencies or setup issues

His dead link falls under the first item. Had a notebook cell crashed, a paragraph described something outdated, or a required package been missing from the setup, those would also belong in a bug report.